**Q: How do I pull the contents of one specific Artifact version through Anthropic's Compliance API, and will I get everything the Artifact holds?**

Call Download Code Artifact Version Content:

```bash
curl https://api.anthropic.com/v1/compliance/apps/code/artifacts/$ARTIFACT_ID/versions/$VERSION_ID \
    -H 'anthropic-version: 2026-10-21' \
    -H "Authorization: Bearer $ANTHROPIC_COMPLIANCE_API_KEY"
```

The response body is that version's content, streamed in chunks with no `Content-Length` header.

You won't necessarily get everything. Some Artifacts keep content outside their versions' files, such as data saved while people use them and files uploaded separately from a version, and a version download does not include it. If the version comes back as a ZIP archive, its index, `files.json`, doesn't list that content either. Neither `files` (what the archive holds) nor `omitted_files` (the version's files it leaves out) shows that it is missing.